Getting back to a conversation after running `/clear` became possible in release 2.1.191 of Claude Code, Anthropic's agentic coding tool. From that release, a user can resume the conversation from a point before the clear took place. The slash command that received this support is `/rewind`.